Why would a Python poller for Claude Managed Agents events stay stuck long after its configured timeout should have fired? Something is trickling bytes to it: heartbeats, a chunked-encoding body that has wedged, or a proxy that misbehaves. Every received byte restarts the read timer, so the call can block with no end. This per-chunk behavior is how the read timeouts work in `requests` with `timeout=(5, 60)` and in `httpx` with `httpx.Timeout(120)`, and neither value bounds total elapsed time.